A topic percentage that seems too high, or a summary paragraph that misdescribes your month, can occasionally turn up because Claude itself generates these parts from your chats and your cloud sessions and tasks. They belong to the monthly recap on Claude's Reflect page, available to Free, Pro, Max and Ultra users with memory enabled. The way to tell Anthropic about an error is the thumbs feedback on that same page.